**Our group has a few hundred people, but the members call only gave me 20. Did I hit a cap?**

You hit the default page size. On the Claude API's List RBAC Group Members endpoint, the optional `limit` query parameter controls how many items come back per page, and when you omit it the value is `20`. Any number from `1` to `1000` is allowed, so a group of a few hundred fits on one page:

```bash
curl "https://api.anthropic.com/v1/organizations/rbac_groups/$RBAC_GROUP_ID/members?limit=1000" \
    -H 'anthropic-version: 2026-10-21' \
    -H "Authorization: Bearer $ANTHROPIC_API_KEY"
```

For groups above 1000 members, keep paging by passing the response's `next_page` token as `page`. The endpoint belongs to the RBAC Groups API, which only Claude Enterprise organizations can use.